Control over data retention stays with the developer when Claude's cross-session files live on infrastructure that the developer operates. The application chooses where and how each file is stored, and it can periodically remove files that have gone unread for a long time. This client-side storage model belongs to Claude's memory tool, and it is the detail that accompanies the tool's zero data retention status. That status is eligible, although Covered Models are subject to restrictions.